**Getting Claude to look something up online**

A request such as comparing project management tools for small teams may call for information from the web. Once an account has the experience where Claude Cowork and chat are one, the user simply describes the task, and Claude looks things up online when that is helpful. Web search works this way because the merged experience has no web search toggle. The behavior applies to Pro, Max, and Ultra accounts reached by the staged rollout, and to Team and Enterprise organizations that have Chat and Cowork unified on.